**Auto mode and wildcard shell allow rules**

Auto mode stopped honoring some wildcard shell allow rules in Claude Code 2.1.326 (November 16, 2026). It was changed to ignore rules such as those that name no program or that start with `$HOME`, leaving the safety check to decide those commands. It also began judging wildcard allow rules whose program is a Windows backslash path, so those calls can be blocked. Exact rules kept their allow, and Anthropic said it planned to restore rules that start with `.\`.